**Storage folder**, under **Settings > Desktop app**, is the setting that gives Claude Desktop on third-party (3P) a folder of its own. By default, 3P mode and standard Claude Desktop (the claude.ai sign-in mode) both write live artifacts, scheduled tasks, and project files to `~/Claude/`, and with the migration to Claude Enterprise off, each lists only its own. When the user clicks **Change** next to **Storage folder**, the app copies everything in the current folder, including the other mode's files, to the new location. The old folder stays in place.